**Q: Is there a way to work with incident.io from inside Claude, or do I have to keep flipping between the two?**

There is an incident.io connector listed in the Claude marketplace on claude.com, and its page carries an "Add to Claude" option. The listing's tagline is "See and manage everything in incident.io," and it says the connector lets you "manage your full incident.io workspace from one place" without switching tools. The coverage it describes is the whole workspace rather than a single feature: incidents, pages, on-call information, follow-ups, trend analysis, the catalog and telemetry from connected observability tools all appear in its description. If you want incident.io in Claude, that marketplace entry is where you add it.